The `/claude-api` skill is the first thing Claude is told to invoke when a user asks to set up, get working or debug the Slack × Claude Managed Agents bridge. That instruction comes from the quickstart's CLAUDE.md project file in anthropics/claude-quickstarts. The skill loads the full Managed Agents API reference, covering agents, sessions, environments, events, webhooks, outcomes, multiagent, vaults and memory stores. Claude must treat it as authoritative for any SDK call it writes or edits, and exact shapes are in its `shared/managed-agents-*.md` docs.